Questions about totals, trends, changes between periods, goal variance or correlations in business data have a dedicated skill in the Alteryx plugin for Claude. To answer them, it draws on the Alteryx One Insights toolset, and Alteryx Auto Insights powers that toolset. On the claude.com marketplace, the skill is listed as alteryx-insights.